**When to start with a new workspace**

Sealed Safety Data might initially land in Anthropic-managed storage, not in your Google Cloud Storage bucket, for certain organizations on Claude Models on Google Cloud (Anthropic managed). Those organizations should consult their Anthropic account team before linking the bucket. Their Claude Console path also differs: they create a fresh workspace and, during creation, pick both the bucket and the card for Enterprise Frontier Safeguards, which is in beta. The organizations concerned are those with a Legacy Zero Data Retention (ZDR) arrangement.